"The install went through without complaint, so the signatures must have been fine," a developer at a sporting-goods wholesaler tells a reviewer after upgrading the company's MCP tunnel in Claude Enterprise with Helm.

A clean install proves nothing about signatures. Anthropic's release workflow does sign three artifacts: the Helm chart, the `tunnel-gateway` image (the proxy) and the `tunnel-client` image. But none of Helm, Argo CD or Docker looks at those signatures when it deploys.

The check is yours to run, and it belongs ahead of every install and every upgrade, not just the first one. Use cosign 3 or later to verify both the signature and the provenance of all three artifacts, with the chart version and digests taken from the MCP tunnel releases page. Deploy by those digests only if all three pass.